**Q: If I'm still posting every tool result back through the API, doesn't Claude read all of it anyway? I don't see where PTC saves anything.**

You do send every result back, but Claude does not see every result. In Programmatic Tool Calling (PTC), Claude writes code that calls your tools in a code execution container, and your application returns tool results through the Claude API whichever caller made the call. What differs is who reads them.

According to the Claude Cookbook tutorial of November 24, 2025, which uses the beta messages API, only results of `direct` invocations are seen by the model. Results of `code_execution_20250825` calls are seen only by the code execution container. That lets Claude's code remove irrelevant content before it reaches the context window. The `caller` field on each `tool_use` block shows which type applies.